**Counting how many tokens the main agent loop generated**

To learn how much output the main loop of one `query()` call produced in the Claude Agent SDK, ignore the assistant messages, whose output figure is a placeholder recorded before generation. The true count is only known at the end of each API response, and Claude Code places it on the result message. Because a call may produce several results, each limited to one turn, the values must be added together. The field to sum is `usage.output_tokens`, shown here in TypeScript inside a loop over the call's messages:

```typescript
if (message.type === "result") {
  mainLoopOutput += message.usage.output_tokens;
}
```